**Replacing a conversation with a summary at a moment you choose (Ruby)**

Swapping earlier messages for a summary is called compaction, and the timing can be yours to pick. At the API level, you send a request with the `compaction` param, get back one `compaction` block, and it takes the place of the messages it covers. Inside the Anthropic Ruby SDK's beta tool runner, a single method handles those steps: `#compact_before_next_turn`. It depends on a beta that you must enable yourself by passing `betas: ["compact-2026-09-04"]` to `client.beta.messages.tool_runner`, because the runner never adds it.

```ruby
runner.compact_before_next_turn
```